One GitHub repository holds the web, mobile and billing packages of a fitness tracking product. The billing package has its own folder of agent instructions, which the agent appears to know about only on some jobs.

Claude Managed Agents (beta) explains this through where it scans. Repository skills are folders with a `SKILL.md` file, and at session start in a cloud sandbox the scan covers the mounted repository's root `.claude/skills` directory. A `.claude/skills` directory elsewhere, such as inside a package subdirectory, isn't announced at session start. Those skills can still surface when the agent reads files under that subtree, which fits billing guidance appearing during billing work.

If the team wants the agent to receive the skill's name, description and path from the start, it should move the skill to `.claude/skills/<skill-name>/SKILL.md` at the repository root.